To see how an individual or a single workflow fits `CLAUDE.md`, settings, hooks, skills, subagents and habits together in Claude Code for real work, a reader can look at complete personal setups that cover the whole arrangement from end to end. Such setups are offered as-is and should not be read as recommendations. They live in the `claude-code/workflows/` directory of the anthropics/claude-code-playground repository on GitHub.